Getting many claude.ai project IDs as a file, for use with the project tag endpoints (beta), takes a role that can view spend by project and a few steps. Open **Organization settings**, go to the spend by project or tag page, group by project, and choose **Export CSV**. The IDs are in the **Project ID** column, for both classic and new-experience projects. Expect some rows without a real name: projects not open to the entire organization are labeled **Private project**.